**Finding the retired model behind a rejected new session**

When new sessions start getting 400 errors after a Claude model is retired, look in three spots on the Claude Managed Agents (beta) agent version in use. Check its own model, then the advisor model that it consults, then the agents in its list. If a listed agent turns out to be the cause, order matters: that agent is updated first, and the agent listing it is updated second to reference the resulting version. The rejected call is session creation, `client.beta.sessions.create()` in the Python SDK.